# Questions from a first run of self-hosted Claude Managed Agents

Access to self-hosted Claude Managed Agents is requested through an Anthropic account team. These answers describe the server's built-in defaults, which its YAML settings file and environment variables can override.

**Which address should my client call?**
The server listens on whatever `server.addr` holds. If neither the file nor `CMA_SERVER__ADDR` sets it, that is `127.0.0.1:8400`.

**I never chose an API key. Where did one come from?**
`server.api_key` (`CMA_SERVER__API_KEY`) has no default value. On the `memory` backend, a server with no key generates one, writes it to a file, and logs the path of that file. This happens only with `memory`. On `postgres` you have to supply the key, except when `auth.refuse_server_api_key` is `true`.

**Why did my data vanish after a restart?**
`store.backend` (`CMA_STORE__BACKEND`) starts out as `memory`, and restarting wipes that store. The other accepted value is `postgres`. The remaining database settings, `store.database_url` and `store.pool_max_conns` among them, apply only with `postgres`.

**Why do my IDs contain the word `local`?**
That word is the ID marker, the text placed after the prefix of every ID the server creates. `server.id_marker` (`CMA_SERVER__ID_MARKER`) defaults to `local`, which yields `sesn_local_01…`. Choosing `none` yields `sesn_01…`, the form that the hosted service uses.

**Can I get more detail, or JSON, from the log?**
Yes. `logging.level` (`CMA_LOGGING__LEVEL`) names the lowest level that gets logged: `debug`, `info`, `warn`, or `error`, with `info` as the default. `logging.format` (`CMA_LOGGING__FORMAT`) switches the output from the default `text` to `json`.